**Q:** We want a per-minute chart of yesterday's usage split by two project tags, nothing else in the grouping. Possible?

**A:** Not in that shape. When a Usage and Cost Analytics API request (beta header `analytics-usage-cost-2026-08-24`) groups by project or project tag with no other dimension, `time_bucket_width` sets the limits:

| `time_bucket_width` | Longest range | Project tags in `group_by[]` |
| --- | --- | --- |
| `1d` or not set | 31 days | Up to 5 |
| `1h` | 3 days | Up to 1 |
| `1m` | 6 hours | Up to 1 |

Minute buckets allow one tag and six hours, so your request breaks both limits and gets a `400` error. Two tags need `1d` or no bucket width. `cost_type` and `token_type` don't count as other dimensions. Setting `time_bucket_width` also makes `ending_at` required.